A publisher converts lengthy equipment manuals into a new house style overnight. With Claude Sonnet 4.6 on the synchronous Messages API, the longest rewrites run into the 128K-token output limit, so the developer splits each manual and stitches the pieces back together.

The Message Batches API offers a higher ceiling in beta. Sending this beta header raises maximum output to 300K tokens:

```
output-300k-2026-03-24
```

The larger limit applies on the Message Batches API only, while synchronous Messages API calls to Claude Sonnet 4.6 stay at 128K tokens. Besides Claude Sonnet 4.6, the header works for Claude Opus 5.5, Claude Opus 5, Claude Sonnet 5.5, Claude Sonnet 5, Claude Haiku 5.5, Claude Opus 4.8, Claude Opus 4.7 and Claude Opus 4.6. A rewrite needing more than 128K but no more than 300K tokens fits without stitching.